The PR review script in the Claude Code Base Action README (`anthropics/claude-code-base-action`) extracts Claude's final answer from the parsed execution log, `executionLog`, by scanning backwards. It prefers the last event with `type === 'result'` and a string `result` field. If no result event was written, it scans backwards again and joins the `text` blocks in `message.content` of the last `assistant` event that has text. The first pass:

```js
let review = '';

for (let i = executionLog.length - 1; i >= 0; i--) {
  const entry = executionLog[i];
  if (entry?.type === 'result' && typeof entry.result === 'string') {
    review = entry.result;
    break;
  }
}
```